"The wait and the percentile" heads the list of decision rules in a measured latency search, where many latency changes to a Claude API workload are weighed on an eval. It names the wait being optimized and the percentile used for it. If the user also watches a second wait and has a limit on it, the rule includes that limit and holds it to the same test as the quality bar. Where a latency target exists, the rule spells out what meeting it means, for example a point estimate under the target in every pass.